Does Anthropic keep an end customer's prompts and Claude's replies in the record that identifies that customer on the Claude API? It doesn't: conversation content isn't part of that record. The record is limited to the information you sent about the customer, together with any enforcement status or program status set by Anthropic. On Claude Platform, this record is called a user profile.